**Q: Fastest way to put all connectors on one sign-in method for a Claude Enterprise custom role? Future ones too.**

Use the **All connectors** row on the role's Connectors tab (Organization settings > Roles). Choose either Individually, where members sign in to each connector with their own account, or Managed authorization (beta), where they connect automatically through your identity provider. Your choice in that row becomes the baseline connection method for every connector, including ones added after you configure the role. Once the role's default is in place, override any individual connector that should use the other method. You might default to Managed authorization, for instance, and switch one connector to Individually.